**`trajectory/scores.tsv` is derived output**

`trajectory/scores.tsv` in an eval hill-climbing project for a Claude-powered app is not something the eval runner writes. The report builder regenerates it, and that holds for both the full builder and the lite one. Its inputs are the files that each round leaves in its `vN/` directory: per-case results in `results.jsonl`, the aggregate in `summary.json` and transcripts under `traces/`.